**Claude Opus 5.6, 5.5 and 5: who can take over**

Claude Opus 5.6 has three permitted fallback models, the models allowed in a `fallbacks` list or in a retry that redeems fallback credit after a refusal: `claude-opus-5-5`, `claude-opus-5` and `claude-opus-4-8`. Claude Opus 5.5 has two, `claude-opus-5` and `claude-opus-4-8`. Claude Opus 5 has a single one, `claude-opus-4-8`. No Fable, Sonnet or Haiku model appears in any of these three lists.